**Keeping clients' context apart**

A private practice with multiple clients needs context from one client or matter to stay out of another. Anthropic's claude-for-legal Commercial Counsel plugin handles this with matter workspaces, which isolate each client or matter and apply only to multi-client private practice. Users create, list, switch and close them, or choose none, through the matter-workspace skill, called with:

```
/commercial-legal:matter-workspace
```